**We're building on Claude Managed Agents. I assumed I could put `display: "titles"` in the agent's thinking config, but I can't find where it goes. What am I missing?**

There is no place for it. A Managed Agents agent doesn't have a `thinking` field, so a display setting can't be attached to it, and thinking titles are not offered there.

Thinking titles, the short status lines streamed while Claude reasons, are a beta feature of the Messages API alone. There you stream the request, set `thinking.display` to `"titles"`, and send the `thinking-display-titles-2026-12-01` beta header. For an agent running on Managed Agents, track its progress through session events instead.